**My Claude API key is a service account key that belongs to the whole organization. How do I say which workspace a request from my Java app is for?**

Send the workspace ID in a request header named `anthropic-workspace-id`. This applies when your API key is a personal key or a service account key that is scoped to the organization, and it holds for Claude API calls made through the Anthropic Java SDK.

Configuring the key and naming the workspace are two separate steps. You can provide the key through `ANTHROPIC_API_KEY` or the builder's `apiKey()` method, while the workspace ID travels in the `anthropic-workspace-id` header. The Java SDK has a per-request option for selecting the workspace.